**How is an exclusion list of custom tools represented for web_fetch on a Bedrock agent, and what limits apply to it?**

It appears as `except.tools` under `tools.agent_toolset_20260401.configs.web_fetch.url_sources.client_tool_results` in the `anthropic_beta_bedrock_agent` data source, the Anthropic Terraform provider's read view of a Managed Agents agent on Amazon Bedrock. The `client_tool_results` attribute states which custom tools' results contribute URLs that web_fetch may fetch, and the read-only `except.tools` list names the tools whose results do not contribute. The list holds between 1 and 128 entries, and each entry has a different name. An empty list is rejected; "all" is the form to use to leave out no tool's results.